**Why Claude Code may ask you to run a skill yourself**

Claude sometimes tries to invoke a skill in Claude Code and is refused. Starting with version 2.1.222, released August 4, 2026, the refusal instructed Claude to ask you to run that skill, and not to reproduce its workflow. This applies to skills marked with `disable-model-invocation`.